**Which accounts Claude Tag acts with**

When Claude Tag works in Slack, on code, or in another tool, it does so through service accounts. The Slack side is covered by the Claude app, work on code goes through the Claude GitHub App, and any remaining tool is reached with credentials an admin has provisioned. Taken together, these service accounts are called the agent identity.